**Value format of `CLAUDE_CODE_WORKER_CHECKIN_SCHEDULE`**

`CLAUDE_CODE_WORKER_CHECKIN_SCHEDULE`, which times Claude Code's reminders to Claude about running background subagents, takes one or more waits separated by commas. Each wait is a whole number of seconds from `1` to `86400` and gives the delay before the next reminder. The last value repeats.

```bash
export CLAUDE_CODE_WORKER_CHECKIN_SCHEDULE="600,1800,3600"
```

Plain digits are required. Any other value or spelling reads as unset, and an unset schedule produces no reminders. The variable applies when `CLAUDE_AUTO_BACKGROUND_TASKS` is `1`, on Claude Code v2.1.283 or later.